# Exercise: reading a frozen timestamp on a storage bucket

**Setting.** An organization on the Claude API uses a customer-owned storage bucket for Sealed Safety Data. It subscribes to `external_storage.failed` and `external_storage.recovered` through organization webhooks (beta).

**Part 1.** On Thursday, the bucket's `status.healthy` is `true`, but `status.last_checked_at` still shows Monday. No events have arrived. What does this suggest?

*Answer.* Anthropic checks the bucket once a day, so the timestamp should advance. When it stalls, the check is reaching no result. In that state `status.healthy` keeps its earlier value, and both events might be missed until a check reaches a result. Inspect the IAM roles that give Anthropic access, since removing or changing one can cause this.

**Part 2.** The role is corrected. The next check reaches a result, and the bucket fails. When should the event arrive, and will it repeat?

*Answer.* `external_storage.failed` usually comes about 15 minutes after the failing check. Later checks don't resend it while the failure continues. Because of the daily schedule, an event can trail the actual change in the bucket by a day or more.

**Part 3.** `status.healthy` is now `false`. List the actions.

*Answer.* Contact the Anthropic account team immediately, once for this failure, because Sealed Safety Data that doesn't reach the bucket might be lost. Work on the fix, then get the bucket again roughly a day after `status.last_checked_at`. If the value is still `false`, repeat the fix and the recheck.

**Part 4.** The value turns `true`. Is the work finished?

*Answer.* One message remains. Tell the account team that the bucket works again, so that they can confirm whether Anthropic needs to recover data from the time of the failure. `external_storage.recovered` usually arrives within minutes of the passing daily check.